Before creating an Azure Kubernetes Service (AKS) cluster for a subtitle-timing tool, a developer must pick a network policy engine. The team also wants the option to cut the agents' code off from the open internet.

With self-hosted Claude Managed Agents, that choice of engine determines which values `egress.mode`, the setting for what sandbox pods can reach, may take. The `closed` and `gateway` modes work only with `cilium`. A cluster on `calico` or `azure` keeps `egress.mode: publicInternet`.

Picking `cilium` is one of three requirements. Those two modes also need extra setup described in the release archive's documentation, and they need LocalDNS off. LocalDNS is a per-node DNS proxy that AKS might enable automatically. In `closed` or `gateway` mode, a sandbox that can reach it won't start. Disable it in each pool that can run sandboxes or the egress gateway.